# Code review: a script that checks an MCP tool through Claude Code

A teammate wants to confirm that Claude Code, Anthropic's command-line coding tool, can call `roll_dice` on a local Streamable HTTP MCP server (a program that gives Claude tools). The server is already running. The draft:

```bash
cd mcp-quickstart
claude mcp add --transport http quickstart http://localhost:3000/mcp
cd ..
claude -p "Roll three 20-sided dice using the quickstart server and tell me each roll and the total." \
  --allowedTools "roll_dice" \
  --output-format stream-json
```

**The registration line is right.** It follows `claude mcp add --transport http <name> <url>`, and Claude Code will reply `Added HTTP MCP server quickstart with URL: http://localhost:3000/mcp to local config`.

**Delete `cd ..`.** The default destination for `claude mcp add` is local config tied to the current project folder. From the parent directory, Claude Code does not see `quickstart`.

**Use the full tool name.** Claude Code refers to MCP tools as `mcp__<server>__<tool>`, with double underscores between the parts. The server part is the registered name, which gives `mcp__quickstart__roll_dice`. That is the value for `--allowedTools`, the flag that lets Claude call the tool without stopping for approval. An interactive `claude` session with no such flag asks permission first.

**Add `--verbose`.** Streaming JSON suits the purpose, since it exposes the actual tool call where the normal output gives only Claude's summary. However, `--output-format stream-json` needs `--verbose` alongside it.

The corrected script, which requires a signed-in Claude Code account:

```bash
cd mcp-quickstart
claude mcp add --transport http quickstart http://localhost:3000/mcp
claude -p "Roll three 20-sided dice using the quickstart server and tell me each roll and the total." \
  --allowedTools "mcp__quickstart__roll_dice" \
  --output-format stream-json --verbose
```